Calling `.Valid()` on an entry of a response's `JSON` metadata field, as in `res.JSON.Age.Valid()`, reports whether the Anthropic Go SDK has a real value for that property. Three conditions must all hold for `true`: the property was present in the response, it was not `null`, and it unmarshaled successfully. Otherwise the result is `false` and the matching struct field contains its zero value. The example uses an illustrative `Animal` response struct with a string `Name` and integer `Owners` and `Age` fields.

```go
raw := `{"age": 4, "name": null}`

var res Animal
json.Unmarshal([]byte(raw), &res)

res.JSON.Age.Valid()    // true
res.JSON.Name.Valid()   // false, res.Name is ""
res.JSON.Owners.Valid() // false, res.Owners is 0
```